After filming a two-hour conference keynote, event organizer Bea needs one exact segment for the speaker and several short upright videos for social media.

The VideoDB plugin in the Claude marketplace has a command for each. /clip cuts a clip or highlight reel:

```
/videodb:clip <YouTube link, URL or m- id> <mm:ss-mm:ss | "highlights of ...">
```

Bea gives the video, then either a minutes-and-seconds range or a "highlights of ..." phrase.

/shorts picks the best moments of a long video for vertical Shorts, Reels or TikToks:

```
/videodb:shorts <YouTube link, URL or m- id> [how many, how long, what kind of moments]
```

Here she can add how many videos she wants, their length and the kind of moments. Both commands take a YouTube link, a URL or an m- id (an identifier starting with m-).